A screenwriting-feedback service sells to film studios and wants Anthropic's safeguards program to cover the studios' requests as well as its own. Its admin has the agreement open and is one click from accepting.

One check comes first when offering Enterprise Frontier Safeguards (EFS) to customers on Claude Platform. In the Verification Portal, the admin reads the **Enterprise Frontier Safeguards** card under **Programs** and looks for a mention of the company's customers. There are three outcomes:

- The card mentions customers, as it should, and the admin can accept.
- It doesn't, and the portal asks about usage. The admin picks **Customer use** before accepting, knowing that the company can't switch back on its own.
- It doesn't, and **Customer use** is never offered. The admin stops without accepting and asks the Anthropic account team.